**Writing a test yourself from a blank start**

Noah, a computer science student, built his first Claude Code plugin and wants to learn exactly what a test is made of. He would like empty files to fill in, with nothing executed yet.

The recommended path is `claude plugin eval init`, in which Claude asks about the plugin and writes the eval cases. For a hand-written case, Claude Code v2.1.269 or later also offers a blank template:

```bash
claude plugin eval init --bare first-case
```

This creates `evals/first-case/` with a placeholder `prompt.md` and one placeholder grader, `graders/criteria.md`, and it runs nothing. A grader is a pass/fail check on the result. Noah replaces the placeholders with a request and a rubric, saves, and runs the case from the plugin root:

```bash
claude plugin eval .
```

If the directory isn't trusted yet, the run first asks `Trust this plugin directory? [y/N]`.